Amazon Bedrock, Amazon Bedrock (bedrock-runtime) and Claude Models on Google Cloud (Google managed) form the group of platforms where Claude vision, the image input feature, accepts base64-encoded image sources and nothing else. Of the three source types for an `image` content block (base64 data, a URL, or a Files API `file_id`), only the first works there. Python code for these platforms starts from encoded data and a media type:

```python
image1_data = "iVBORw0KGgoAAAANSUhEUgAAAAEAAAABCAIAAACQd1PeAAAADElEQVR4nGP4z8AAAAMBAQDJ/pLvAAAAAElFTkSuQmCC"
image1_media_type = "image/png"
```